What happens when a volunteer stops answering the phone, or when something goes wrong that nobody foresaw? A study nurse is asking this while reviewing the outline of a draft prepared with the clinical-trial-protocol skill for Claude Code, part of Anthropic's anthropics/healthcare repository.

Two sections of the skill's fixed table of contents address her questions. Section 7 covers 7.1 Discontinuation of Study Intervention, 7.2 Participant Discontinuation/Withdrawal from the Study, and 7.3 Lost to Follow-Up, the heading for the unreachable volunteer. Section 8, Study Assessments and Procedures, covers 8.1 Efficacy Assessments, 8.2 Safety and Other Assessments, 8.3 Adverse Events and Serious Adverse Events, and 8.4 Unanticipated Problems. Subsection 8.4 divides into the definition of unanticipated problems (UP), unanticipated problem reporting, and reporting them to participants. Step 2 of the skill lists these headings in the contents, although that step writes only the title page and Sections 1 to 6.